**Picking a system prompt form for a Python agent**

A large prompt stored on disk is loaded in the Python Agent SDK with a dictionary of type `"file"` and a `"path"`. Claude Code's own system prompt comes from the `"claude_code"` preset, which also takes an optional `"append"` key. For your own text, a plain string is enough, while the `"custom"` dictionary with a `"prompt"` key adds the ability to set `"snapshot"`. All four are values for the `system_prompt` option of `ClaudeAgentOptions`, which is `None` by default.

```python
from claude_agent_sdk import ClaudeAgentOptions

from_disk = ClaudeAgentOptions(system_prompt={"type": "file", "path": "prompt.txt"})
preset = ClaudeAgentOptions(system_prompt={"type": "preset", "preset": "claude_code"})
custom = ClaudeAgentOptions(system_prompt={"type": "custom", "prompt": "You review code."})
```